`ANTHROPIC_API_KEY` is the environment variable from which the Anthropic Go SDK reads its Claude API key by default. A client created with no options relies on it, while `option.WithAPIKey` supplies the key explicitly.

```go
fromEnv := anthropic.NewClient()

explicit := anthropic.NewClient(option.WithAPIKey("my-anthropic-api-key"))
```

One kind of key has an added requirement. When it is a personal or service account key scoped to the organization, requests must carry the workspace ID in the `anthropic-workspace-id` header.